**`client.beta.compliance.review.cases` in the Anthropic TypeScript SDK**

`client.beta.compliance.review.cases` is the beta namespace for compliance review cases. `retrieve` takes a case ID and sends GET /v1/compliance/review/cases/{case_id}; `respond` takes a case ID and sends POST /v1/compliance/review/cases/{case_id}/respond. Each returns a `BetaComplianceReviewCase`. `list` sends GET /v1/compliance/review/cases and returns a `BetaComplianceReviewCasesPageCursor`. The `{ ...params }` argument is the request parameters object.

```ts
client.beta.compliance.review.cases.retrieve(caseID, { ...params }) // -> BetaComplianceReviewCase
client.beta.compliance.review.cases.respond(caseID, { ...params }) // -> BetaComplianceReviewCase
client.beta.compliance.review.cases.list({ ...params }) // -> BetaComplianceReviewCasesPageCursor
```